`model` appears twice in a Claude Messages API request that uses the advisor tool (beta, header `advisor-tool-2026-03-01`). At the top level it names the executor, the model that carries out the task. Inside the `advisor_20260301` tool definition it names the advisor, the model consulted mid-generation for strategic guidance. The API checks the two values together, and an unsupported combination fails with a `400 invalid_request_error` that names the pair. This JSON request fragment pairs a Claude Sonnet 5.6 executor with a Claude Opus 5.5 advisor:

```json
{
  "model": "claude-sonnet-5-6",
  "tools": [
    {
      "type": "advisor_20260301",
      "name": "advisor",
      "model": "claude-opus-5-5"
    }
  ]
}
```